**Q: I've always swapped the `tools` list mid-conversation to give Claude new abilities. Is there a cheaper way in the Python tool runner?**

There is. Altering the `tools` param partway through a conversation misses the prompt cache for everything sent up to that point. With the `inline-tools-2026-09-15` beta, a tool change travels as a message instead, and the Anthropic Python SDK tool runner does this through `runner.add_tools()` and `runner.remove_tools()`. Meanwhile `tools` goes out on every request exactly as you originally passed it.

The runner doesn't turn the beta on for you, so include `betas=["inline-tools-2026-09-15"]` in your call to `client.beta.messages.tool_runner()` before using either method.